**I assumed `async_tools` was a boolean. Is `true` what a scheduled deployment expects?**

It takes an object with a `type`. To run the sessions of a Claude Managed Agents scheduled deployment (beta) with async tools, include this when you create or update the deployment:

```json
{ "async_tools": { "type": "enabled" } }
```

Turning them off uses `{"type": "disabled"}`. Don't send `null` for that purpose, because the request gets a 400 error.

The field name changes by SDK: Java and PHP call it `asyncTools`, while C# and Go call it `AsyncTools`. Before enabling it, account for the cost, since async tools can add runtime and token costs to each run. Each session copies the setting at start, so a change applies from the next run.